A developer advocate is deciding which AI assistant deserves most of her team's integration work and wants to see how another company chose. Supermetrics, which supplies marketing data, faced the same question. It shipped its MCP server, the server that AI assistants call to reach Supermetrics' tools and data, across the major assistants, but it put its heaviest investment into Claude. According to Anthropic's case study, the reason was that the Claude experience matched the way marketers work. Two things stood out. Claude Cowork draws charts inline in the conversation, so a marketer reads a report rather than parsing raw numbers. And Claude's connector marketplace had matured enough for the Supermetrics team to build on it with confidence.